Priya, a data analyst at a publisher, keeps getting a "not found" status when her script asks for a Claude project's labels. She has checked the project ID three times, and it's correct.

She is calling Get Project Tags in the Claude Admin API, `GET /v1/organizations/apps/projects/{claude_project_id}/tags`, and that endpoint returns `404` in two cases that have nothing to do with a mistyped ID. The first is a request that leaves out the header `anthropic-beta: ce-project-tags-2026-10-09`. The second is a request from an organization that doesn't have access to project tags, a feature in beta for eligible Claude Enterprise organizations. Priya should check her outgoing headers first, since a raw HTTP script has to send the beta header itself while the SDKs and the `ant` CLI send it automatically. If the header is present, her organization's access is the next thing to confirm.